Which host gets which variable depends on its role in a self-hosted Claude Managed Agents (beta) deployment. The host that handles webhooks has to verify the payloads it receives, and the key for that check goes there as `ANTHROPIC_WEBHOOK_SIGNING_KEY`. The host that runs the worker may need an API endpoint other than the default; that override is optional and is set on the worker host as `ANTHROPIC_BASE_URL`.